**Tool span content attributes in Managed Agents**

A tool span records one tool use in an OpenTelemetry trace of a Claude Managed Agents session. Under the Full content mode it has two attributes for the call itself: `gen_ai.tool.call.arguments` for the arguments and `anthropic.tool_result.content` for the result. Full content must be chosen, as Metadata only is the default. If content exceeds the span's limit (0.75 MB by default), tool spans drop blocks from the end of the result and `anthropic.content.truncated` is set to `true`.